Amara directs engineering at a game studio on Claude for Enterprise. She wants to know how much shipped work had help from Claude Code, so she asked developers to mention it in pull request descriptions. Most forget.

Contribution metrics in the Claude Code analytics dashboard replace that habit. They show the pull requests and lines of code shipped with Claude Code assistance, once the studio connects its GitHub organization. The feature is in public beta and is available on Claude for Teams and Claude for Enterprise plans; Admins and Owners view the results at claude.ai/analytics/claude-code.

One limit affects Amara's totals. Usage through the Claude Console API or through third-party integrations is not included. If her tools group runs Claude Code through a Console API account, its usage does not count toward these metrics.